**Why some server settings already apply when Claude Desktop starts**

Between launch and the moment Claude Desktop applies a fresh configuration from the organization's bootstrap server (the hosted endpoint that serves per-user settings), a few server-sent settings can already be active. They come from the small record that the device kept from the previous applied response. The record is not a guarantee, because it disappears when the user signs out of the app. The dependable way to cover that early period is to put the same setting in the device's own configuration as well as in the server's response.